**Who can read what in an Enterprise Frontier Safeguards workspace: common questions**

Enterprise Frontier Safeguards (EFS) is a beta feature of Claude Platform that you turn on per workspace in the Claude Console.

*The data lands in our own bucket, so can we open it?*

It depends on the kind of data. The **Sealed Safety Data storage** setting decides where Anthropic sends Sealed Safety Data, meaning prompts, responses, and model reasoning. Anthropic encrypts that data in its own format, and it stays unreadable to your team even when your bucket holds it.

*What is meant for us to read?*

Transcripts and Safety Cases are. A second, optional setting called **Safety Case and Transcript storage** names the place where Anthropic delivers them. You can choose your bucket there while setting up EFS or come back to it afterward.

*What happens if we never change that second setting?*

It remains at **Not copied to your storage**. Safety Cases then reach your team only if your organization has access to the Safety Cases API.

*Will Anthropic staff review cases for us?*

No. Anthropic Human Review is always off under EFS, and the Claude Console switches it off for the workspace at the moment you save. Reviewing any Safety Cases that Anthropic sends becomes your organization's job, so pick the people who will do it.

*Does every request get a Transcript?*

A request sent while the Compliance API is off has no Transcript, which leaves your team unable to review it later. Confirm that the Compliance API is on before the first request goes to the workspace, and keep it on from then on.